# Budgeting note: what a developer still pays under Linked billing

Turning on Linked billing, the beta Claude API feature that charges a product's Claude usage to customers' own Claude organizations, leaves three kinds of cost that a developer should forecast.

**Usage covered by choice.** One customer's traffic can be divided. The requests marked as customer-paid go to that customer's organization at the customer's own rates, as the Linked Billing Beta Terms describe, and the developer pays for the remainder.

**Usage that can't be passed on.** Message Batches and Claude Managed Agents can't bill a customer, and neither can Messages API requests with billable code execution. An ineligible organization, such as one billed through a cloud marketplace, can't be charged either. Serving these requests means sending them as developer-paid.

**Deliberate resends.** A customer's account may have no credit that can pay. The Claude API then refuses the request; it doesn't fall back to the developer's account. A cost arises only if the developer sends the request again and pays for it.

An organization that Anthropic has limited to billing customers can't pay for requests itself, so none of these routes is open to it.

When forecasting by model, note the ones that Linked billing supports: `claude-haiku-4-5-20251001`, `claude-haiku-5-5`; `claude-sonnet-4-6`, `claude-sonnet-5`, `claude-sonnet-5-5`, `claude-sonnet-5-6`; `claude-opus-4-5-20251101`, `claude-opus-4-6`, `claude-opus-4-7`, `claude-opus-4-8`, `claude-opus-5`, `claude-opus-5-5`, `claude-opus-5-6`; `claude-fable-5`, `claude-fable-5-1`, `claude-fable-5-2`; and `claude-mythos-preview`, `claude-mythos-5`, `claude-mythos-5-1`, `claude-mythos-5-2`.